If you count on a proxy to control where Claude Code sessions send data, check first whether they can reach the Anthropic API on their own. A runner that skips the proxy for registration and registers directly with Anthropic has that API access open, and its sessions can use it too. The same is true anywhere else the egress rule for runners permits the connection. While such access exists, the self-hosted Agent Proxy, a public beta, isn't a dependable limit on session data.